"Signed in as a different account" is a message that can appear after you follow the setup link for Claude Models on Google Cloud (Anthropic managed). The link is the one emailed during setup of your Anthropic organization. To fix the problem, click **Log out and continue**. Then use the contact email address that you entered in the Anthropic setup flow.